Out-of-policy commands, database modifications that lack approval, and external transfers without authorization are destructive actions an AI agent might attempt. Intercepting them at the moment of execution, ahead of any harm, is a capability claimed by Cyera, an AI Security Platform powered by Claude, in its Claude Marketplace listing.